To gather results from background tool calls, a Claude async tool loop in Python pauses until any one job completes, for at most a given number of seconds. After the pause it takes all completed jobs, not only the first, out of its `running` dict of futures and builds a final Messages API `tool_result` for each; unfinished jobs stay in the dict. The pause is a single call from `concurrent.futures`: `futures.wait(running.values(), timeout=seconds, return_when=futures.FIRST_COMPLETED)`.